**Which products have stable session coverage in the Compliance API?**

*Before I build on the session endpoints, I want to know which parts are still beta.*

Stability depends on the product in which the session ran. The Compliance API's local session endpoints (sessions on users' machines or in Claude add-ins) and remote session endpoints (sessions in the cloud) are stable for Cowork, Claude Code, and Claude for Microsoft 365 sessions.

Coverage is in beta for sessions in:

- Claude Science
- The Claude add-ins for Google Docs, Google Sheets, and Google Slides
- Claude in Chrome
- Claude Tag
- The new projects experience

Both endpoint families serve Claude Enterprise content.